Wen, a freelance translator, clicks the install button on a Microsoft listing page for the third time and lands on the same page again. He assumes his laptop is at fault and considers trying from his desktop computer. His browser, however, is signed in to an old Microsoft account, while Outlook uses his business account.

The device is not the issue when "Get it now" for Claude for Outlook does nothing or returns to the same page. Outlook add-ins are installed on a mailbox, not on a device, so the account on the listing page matters. Wen signs in to the listing page with the same Microsoft account that he uses in Outlook and selects "Get it now" again.

If the install still fails to complete, the organization behind the mailbox may restrict who can install Outlook add-ins, which a Microsoft 365 administrator can resolve.